# Error reference: three session errors and whether the session survives

A client of self-hosted Claude Managed Agents can sort these errors by one question: can this session still do work, and when?

## `tool_use_limit_reached_error`: continues now

The turn is over, but a `user.message` picks the session up again. A client that sends this message automatically needs a session budget, because otherwise nothing caps what the session can spend. The error has two possible origins:

1. The primary thread reached 500 consecutive replies that called tools, with no answer from a client or a worker (the process that runs tools such as `bash`) in between. An agent that uses nothing but MCP tools is an example. No setting changes this number.
2. Replies ran out of room in the middle of a tool call. You can recognize this case by the start of the message, `This turn stopped because 5 model responses`. Request the work in smaller pieces.

## `model_request_failed_error` on every turn, after a rollback: continues later

Releases 0.16.x and earlier can't always continue a session that a newer release served. When such a session fails this way on each turn, start a new session for now. The earlier one can continue after your next upgrade. The wording depends on the provider:

| Provider | Error text |
|---|---|
| Claude API | `The block is bound to a different conversation` |
| Other providers | `the model request failed with status 400` |

## `unknown_error`, after the same rollback: doesn't continue

An existing session that fails with `unknown_error` after a rollback to 0.16.x or earlier has ended. It can't continue, so a new session is the only way forward.